**Q: New to all this. My team reaches Claude through Microsoft Foundry. Where do I set up "Signing in with Claude" and create user profiles?**

Neither is done on Foundry, because Claude in Microsoft Foundry supports neither feature. Each has a route through Anthropic's own API instead.

For Signing in with Claude, create your app in an organization on the first-party Claude API. For profiles, the user profile endpoints at `/v1/user_profiles` are not supported on Foundry, so create the profiles on the Claude API.

Both limits apply to Foundry generally. Picking the hosted on Anthropic option for a Foundry deployment, as opposed to hosted on Azure, doesn't enable them, since that deployment is still Claude in Microsoft Foundry and not the first-party Claude API.